A stage-management app helps regional theaters turn rehearsal notes into cue sheets. Its developer wants each theater to pay for its own Claude usage and is writing a readiness checklist, but so far the only item is "add a button."

The feature is Linked billing, part of the Claude Platform OAuth beta, and the checklist needs three entries:

1. An OAuth app, the product's registration with Anthropic, created in the Claude Console by an Admin of the developer's Claude organization.
2. An identity provider that issues tokens to the app's back end. Any OpenID Connect issuer works.
3. For each theater, a Claude organization that pays Anthropic directly.

The first two are the developer's job, and the third depends on the customer. As prerelease software, Claude Platform OAuth can change and might not suit production use.